After rolling out a new dispatcher process on GKE, an on-call engineer sees one session's work item fail to hand off and come back from the queue while its old pod is still up.

This is expected behavior of `cma-dispatcher` from anthropics/anthropic-cli on the direct path (`-claim-mode direct`), which the GKE add-on needs. There the dispatcher creates each Sandbox from the template, and the pod's fetch container reads a per-sandbox nonce from a Secret the Sandbox owns. The pod presents that nonce to prove its identity. An existing Sandbox is reused only while the dispatcher still holds its nonce.

A restarted dispatcher holds no nonces and may not read Secrets back. As long as such a Sandbox's pod exists, it might be running a turn, so the handoff fails and the work item redelivers.